**ticket-deflector and the voice profile**

ticket-deflector, a customer-reply skill in Anthropic's small-business plugin, tells Claude to read a shared file before drafting anything:

```
../../../shared/voice-profile.md
```

Claude then writes in the owner's actual register, meaning the tone and style that the business owner really uses. The skill's gotchas file gives two contrasting cases. An owner who is short and direct gets a short, direct draft. An owner who is warm and chatty gets warmth, and their punctuation quirks are preserved.